# The shape of a vault credential in Terraform

In the Anthropic Terraform provider, which is in public beta, the `anthropic_beta_vault_credentials` data source reports a vault's credentials through a read-only list called `items`. Every element of the list describes one credential.

Three attributes identify the credential. The `id` is its unique ID and has the form `vcrd_...`, `display_name` is a human-readable name, and `vault_id` names the vault that the credential belongs to. A Map of String called `metadata` carries arbitrary key-value pairs attached to the credential. Both `created_at` and `updated_at` are timestamps in RFC 3339 format, while `archived_at` records when the credential was archived and is null for one that is not archived.

The remaining attribute, `auth`, is the authentication configuration. It nests three read-only attributes: `environment_variable`, `mcp_oauth` and `static_bearer`.

Under `items.auth.environment_variable` there are three fields. The environment variable's name is in `secret_name`. The place in an outbound request where the secret value is substituted is described by `injection_location`, and the outbound hosts on which that substitution happens are described by `networking`.

Under `items.auth.mcp_oauth` there are also three fields. The URL of the MCP server that the credential authenticates against is in `mcp_server_url`, a String marked Sensitive. The expiry of the access token is in `expires_at`, written in RFC 3339 and absent when the expiry isn't known. If the credential supports token refresh, `refresh` holds its refresh token configuration.